"Sync my wallets", "Pull balances for everything" and "Run the commit" all ask Tres Finance to collect on-chain data. So do requests containing "commit", "collect", "data collection", "pull data", "fetch on-chain data", "sync wallets" or "refresh balances". A user who has just uploaded wallets and is now ready for their on-chain data is in the same position. In the TRES Finance plugin for Claude Code, each of these cases is meant to trigger one skill, tres-data-collection-commit.